**I'd like to help moderate the MCP community. Do I have to be a Maintainer first, and would it pull me off the technical track?**

Neither is the case. Community Moderator in the Model Context Protocol (MCP) project requires Member status, the level for established, active contributors, with no minimum time beyond that. You also need composure and good judgment, discretion and fairness in sensitive situations, and working knowledge of the Code of Conduct. One Core Maintainer or Lead Maintainer sponsors and approves you.

The role is a parallel track that you may hold alongside any other role. Technical advancement doesn't require it, and moderation work counts toward every role.